# How to manage an organization's telemetry destinations in Go

Anthropic's Go SDK (anthropic-sdk-go) exposes telemetry destinations as an organization-level resource under `client.Organization.TelemetryDestinations`. In the snippets, `client` is the SDK client, `ctx` is a `context.Context`, and `destinationID` is a string that identifies one destination.

**Create a destination.** Pass an `anthropic.OrganizationTelemetryDestinationNewParams` value to `New`. The SDK sends POST /v1/organizations/telemetry_destinations and returns `(*anthropic.TelemetryDestination, error)`.

**Test it.** `Test` needs only the context and the ID, with no params struct. It posts to /v1/organizations/telemetry_destinations/{destination_id}/test and returns `(*anthropic.TelemetryDestinationTestResponse, error)`.

```go
result, err := client.Organization.TelemetryDestinations.Test(ctx, destinationID)
```

**Read, change or delete it.** Three methods share the path /v1/organizations/telemetry_destinations/{destination_id}. `Get` uses GET, `Update` uses POST, and `Delete` uses DELETE. Of the three, only `Update` takes a params struct, shown here as `body` of type `anthropic.OrganizationTelemetryDestinationUpdateParams`.

```go
current, err := client.Organization.TelemetryDestinations.Get(ctx, destinationID)
updated, err := client.Organization.TelemetryDestinations.Update(ctx, destinationID, body)
deleted, err := client.Organization.TelemetryDestinations.Delete(ctx, destinationID)
```

Both `current` and `updated` are `*anthropic.TelemetryDestination`, while `deleted` is `*anthropic.DeletedTelemetryDestination`.

**List destinations.** `List(ctx, query)` takes `anthropic.OrganizationTelemetryDestinationListParams`, sends GET to the same path that `New` posts to, and returns `*pagination.PageCursor[anthropic.TelemetryDestination]`.

**See the workspaces of one destination.** Call `client.Organization.TelemetryDestinations.Workspaces.List(ctx, destinationID, query)` with a query of type `anthropic.OrganizationTelemetryDestinationWorkspaceListParams`. The request is GET /v1/organizations/telemetry_destinations/{destination_id}/workspaces, and the result is `*pagination.PageCursor[anthropic.TelemetryDestinationWorkspace]`.